An IT administrator supporting a university's legal office installs a plugin that drafts weekly check-ins to outside law firms. A week passes, nothing has run, and the lawyers ask him what is broken.

Nothing has to be broken for that to happen. The `/oc-status` skill in the litigation-legal plugin of Anthropic's claude-for-legal repository is designed to run weekly, but automated scheduling requires a scheduled-tasks integration that is not bundled with the plugin. Installing the plugin alone does not start a weekly run.

The skill's suggestion is a recurring reminder, for example Monday morning on a calendar, to invoke:

```
/litigation-legal:oc-status
```

When someone runs that command, the skill tells Claude to load the matter log, filter the matters, draft a status email to outside counsel for each one in scope, and write a run summary.